**How to Use the Laravel Boost Plugin with Claude**

Laravel Boost appears among the plugins in the Claude marketplace, where its listing showed 21,924 installs. It is a Laravel development toolkit delivered as an MCP server, the component that connects Claude to a Laravel application, and it is built to give intelligent assistance for such applications.

**Know the command behind it.** The plugin runs as an MCP server via this Artisan command:

```
php artisan boost:mcp
```

Through that server, Claude gets direct access to the structure and capabilities of your Laravel application.

**Ask for a Laravel-specific task.** You use the plugin by asking Claude for help in ordinary language. The marketplace listing offers four example prompts.

For a new table, name the table and its columns: "generate a migration for a posts table with title and content columns".

For a model, ask Claude to "create an Eloquent model with relationships".

For routing, the example is "set up API routes for a resource controller".

For maintenance work, the listing suggests "run artisan commands to clear cache and optimize the application".

The first three prompts ask Claude to generate, create or set up part of the application. The fourth asks it to run Artisan commands. Only the migration prompt names concrete details, the `posts` table and its `title` and `content` columns.